In a services agreement, the indemnification clause, which says who covers whose losses, protects only one side. A commercial lawyer usually fixes this by retyping the clause and then repairing the numbering that the edit broke.

Claude for Word can be asked to revise contract language in place. It is Anthropic's add-in for Microsoft Word on Pro, Max, Team, and Enterprise plans, and it edits selected text while preserving the surrounding styles, numbering, and formatting. The lawyer selects the clause and writes: "Make the indemnification mutual and insert our standard fallback language."

In tracked changes mode, the edit lands as a revision to accept or reject in Word's native review pane. The lawyer reviews it before accepting and verifies that the wording matches the firm's playbook and standard positions. Counterparty sends without human review are not recommended.